# Design note: two managed settings for fast mode and effort in Claude Code

An organization that wants to restrain token spend in Claude Code can deploy these keys in managed settings:

```json
{
  "fastModePerSessionOptIn": true,
  "maxEffortLevel": "medium"
}
```

**Per-session opt-in for fast mode.** Fast mode delivers speed at a higher price per token, and ordinarily one `/fast` command saves `fastMode` to a developer's user settings so that later sessions on a supported model begin with it on (for Fable 5.2, only if it was turned on while using Fable 5.2). With `fastModePerSessionOptIn` at `true` instead of its default `false`, each developer has to run `/fast` anew in each session. Owners on Team or Enterprise plans can apply this to the whole organization through server-managed settings.

The policy is reversible. Claude Code doesn't strip `fastMode` from anyone's file, so switching the opt-in key off brings the earlier behavior back.

Managed deployment has two side effects. A `fastMode: true` supplied with `--settings` stops counting, and `/fast on` is refused in non-interactive mode, the VS Code extension and cloud sessions, with a message that the organization has disabled fast mode.

**Ceiling on effort.** Effort level controls how deeply the model reasons. `maxEffortLevel`, which needs Claude Code v2.1.267 or later, limits the highest level and leaves lower ones selectable. Its values are `"low"`, `"medium"`, `"high"`, `"xhigh"` and `"max"`; `"max"` imposes no ceiling, and neither does the unset default. Any settings file accepts the key, and placing it in managed settings enforces it for the organization. Among caps from several scopes the lowest wins, and the same rule settles a conflict with an organization effort limit for a model. The cap is applied on the client, so some requests can run above it.